**Finding stock under inspection in M3**

Stock that is being inspected must stay out of available stock, and Claude for Manufacturing's nonconformance (NCR) containment treats it as held already. To spot it in the Infor M3 ERP, the plugin's skills look at the balance, which is where M3 keeps inspection status. Code `1` flags stock under inspection, while approved stock shows `2` and rejected stock shows `3`. The field holding these codes is `BalanceIdStatus`.